**How a Cloud KMS key shows which Anthropic organization it serves**

Each Google Cloud KMS key used for customer-managed encryption keys (CMEK) in Claude has to be tied to a particular Anthropic organization. The tie rests on the organization's UUID, which claude.ai shows on **Organization and access** (under **Organization settings**) and the Claude Console shows on its Organization settings page. Drop any `org_` prefix and use lowercase letters. That UUID completes a label named `anthropic-org-<ORGANIZATION_UUID>`, set to `true`.